Cora is a plugin listed in the Claude Marketplace on claude.com. Once connected, it brings a company's entire customer operation into Claude, according to the listing. The listing summarizes the plugin in three short lines: "Query all your customer data. Prep for every meeting. Run agents that do the work." A user adds Cora from its Marketplace page through the "Add to Claude" link, which opens in a new tab.